**Q: Does it matter which line comes first, sending the prompt or subscribing to events? I'm on the Ruby SDK with Claude Managed Agents and would naturally send first.**

A: Order matters: subscribe first. The live feed, delivered as server-sent events (SSE), carries only what happens after it opens, so anything the session emits between your message and your subscription never shows up on it. The method that opens the feed is `client.beta.sessions.events.stream_events(session.id)`, and you read the returned object with `stream.each`.

```ruby
stream = client.beta.sessions.events.stream_events(session.id)

client.beta.sessions.events.send_(
  session.id,
  events: [{
    type: "user.message",
    content: [{type: "text", text: "Review the auth module"}]
  }]
)

stream.each { |event| puts "#{event.type}: #{event.id}" }
```

A real loop also needs exit conditions and has to answer tool calls that pause for approval.